The `ScreenShareManager` example in the Zoom plugin (partner-built, in Anthropic's knowledge-work-plugins repository) is C++ code for subscribing to screen shares with the Zoom Video SDK on Windows. It opens by including `windows.h` and `<map>`, then three SDK headers: `zoom_video_sdk_api.h`, `zoom_video_sdk_interface.h` and `zoom_video_sdk_delegate_interface.h`. The macro `USING_ZOOM_VIDEO_SDK_NAMESPACE` follows, ahead of the class definition.

```cpp
#include <windows.h>
#include <map>
#include "zoom_video_sdk_api.h"
#include "zoom_video_sdk_interface.h"
#include "zoom_video_sdk_delegate_interface.h"

USING_ZOOM_VIDEO_SDK_NAMESPACE
```